# Reference card: how `EnvironmentWorker` paces tool calls and memory syncs

`EnvironmentWorker` serves `self_hosted` environments for Claude Managed Agents (beta, header `managed-agents-2026-04-01`) in the Python, TypeScript and Go SDKs. Three of its options govern what happens around tool calls.

| Python | TypeScript | Go | Default |
| --- | --- | --- | --- |
| `max_concurrent_calls` | `maxConcurrentCalls` | `MaxConcurrentCalls` | 1 |
| `memory_sync_interval` | `memorySyncIntervalMs` | `MemorySyncInterval` | 15 seconds |

The third is `memory_sync_deletions` (TypeScript `memorySyncDeletions`, Go `MemorySyncDeletions`).

**Which calls may overlap**

- At the default of 1, none. The session's calls run one at a time.
- Above 1, calls belonging to different session threads run concurrently. Your tools must be safe to call that way.
- Above 1, two calls from the same thread still wait for each other, unless the session has async tools.
- In a session with async tools, only calls to the same built-in tool are serialized. A `write` and an `edit` count as calls to one tool.
- For no limit at all, pass `None` in Python, `null` in TypeScript or `-1` in Go.

**When memory stores sync**

The interval is a minimum spacing between two syncs of the attached memory stores while the session runs. It is not a schedule. The worker consults it after each call to a tool that runs in your sandbox, so the check follows tool activity instead of the clock. With the default, a sandbox tool call that returns 5 seconds after the last sync is too early to trigger another one.

**What a local delete means**

When the agent removes a file from its local copy of a store, `memory_sync_deletions` determines whether the file is deleted from the store as well.